Searching a knowledge base, digging through the web in detail or calling tools over and over is exploratory work, and on Claude Opus 4.7 it shares a starting level with coding and agentic tasks. That level uses meaningfully more tokens than `high`, so the output limit needs to grow with it: try about 64k for `max_tokens` and adjust, which leaves space for thinking and acting across tool calls and subagents. The same large limit applies at `max`. The starting level is `xhigh`, a value of the Messages API's effort parameter, `output_config.effort`.